For `risk_detection.serve`, unset and `true` aren't equivalent in self-hosted Claude Managed Agents. The key decides whether the server offers risk detection, which flags risky agent sessions. Unset, the feature is on if the server can run it, and `false` turns it off.

```yaml
risk_detection:
  serve: true
```

Written by you like this, the value stops the server from starting if `retention_age` is under `672h`, if a `mail` section sets only one of `mail.username` and the password, or if the server is set up for several tenants.